**Decision guide: sign-in and authorization in Claude Code, June 2025 releases**

Claude Code changed several kinds of authentication within one month. Match the situation to the release that addressed it.

**You have a Claude Pro subscription.** Version 1.0.11 (June 4, 2025) was the release that let Claude Code also be used with Claude Pro.

**You want to move to a Claude Max plan.** The `/upgrade` slash command, also from 1.0.11, was added for smoother switching to Max plans.

**You would rather not see the login selection screen.** Look to the `forceLoginMethod` setting. Version 1.0.32 (June 24, 2025) added it as a way to bypass that screen.

**A remote MCP server uses OAuth.** MCP is the open standard Claude Code uses to connect to tool and resource servers. Version 1.0.27 (June 18, 2025) brought OAuth to remote MCP servers over both SSE and HTTP. It was also the version that first supported Streamable HTTP servers and let MCP resources be @-mentioned in a prompt. If the setup depends on MCP OAuth Authorization Server discovery, the release to look for is 1.0.35 (June 25, 2025).

**You planned to send a `Proxy-Authorization` header through Claude Code's credentials.** Rule out both `ANTHROPIC_AUTH_TOKEN` and `apiKeyHelper` for that purpose. Version 1.0.37 (June 30, 2025) removed the ability to set the header by either route. This entry differs from the others in direction: the earlier items became available with a newer version, while this ability ended with one.